**I've been assuming that once I hit the Claude Admin API sign_out endpoint for a member, everything tied to them stops, API keys and scheduled jobs included. Is that right?**

No, the call is narrower than that. For a Claude Enterprise member, `POST /v1/organizations/users/{user_id}/sign_out` ends their sign-in sessions and trusted devices on every browser and device, and it also ends their OAuth tokens for your organization. Three things are left untouched: API keys, cloud sessions that are already running, and scheduled routines. Anthropic's changelog of Nov 5, 2026, which introduced this beta endpoint, tells admins to check those three separately.